Two sets of captured Claude API conversations can both finish a replay with nothing dropped and mean opposite things. In the first, most turns resend earlier thinking blocks, so the preserved-thinking check, which matches each block to its conversation, was exercised repeatedly; this is the wanted result. In the second, thinking seldom comes back, so the measurement itself is broken. Only the first kind of test slice gives a valid result of zero preserved-thinking breaks.